**Part 0 of the corporate-legal interview: who uses the plugin**

Part 0 is the opening block of questions in the cold-start interview of Anthropic's corporate-legal plugin (anthropics/claude-for-legal). One of its questions asks who will use the plugin day to day and offers three answers. The first is a lawyer or legal professional: an attorney, a paralegal, or legal ops working under attorney oversight. The second is a non-lawyer with attorney access, such as a founder, business lead, contracts manager, HR or procurement person with an in-house or outside attorney to consult. The third is a non-lawyer without regular attorney access.